**Do I have to log in to my remote MCP server separately from the MCP Inspector web UI and from the command line?**

No. The MCP Inspector has three clients, the web app, the CLI and the TUI (its terminal interface), and each one implements the complete MCP authorization flow, which is OAuth. All three need it because remote MCP servers usually require authorization. The tokens that a login produces are shared on disk, so you authenticate once and the other clients can use that login. If you finish the browser sign-in from the web client in the morning, you can reach the same server from the CLI or TUI afterwards with those credentials, and it works the other way around too.